# Monitoring note: where memory problems show up

Operators of Claude Managed Agents (beta) self-hosted sandboxes see memory stores from two places. One is the session's event stream, where the agent's memory reads and writes appear as ordinary tool events. The other is the log of the worker, the process that downloads each store into the sandbox and syncs changes. Two kinds of problem differ sharply in how visible they are.

**The loud one: an occupied path.** When anything already exists at a store's path, such as `/mnt/memory/user-preferences`, the worker fails the work item. A read-only volume mounted there is one cause, because the mount places a directory at that path.

**The quiet one: a discarded change.** Suppose a store is attached with `access: "read_write"` and the agent edits or deletes a memory file. The tool call succeeds. If that same memory also changed in the store since the previous sync, the next sync overwrites the edited file, or restores the deleted one, with the store's version. The agent's work is gone although its tool reported success.

No message about this reaches the agent. The only evidence is a warning in the worker's log.

**Consequences for monitoring.**

- Collect and keep worker logs, since without them a lost edit leaves no trace.
- Don't count successful `write` or `edit` events as memories saved. Those tools change only the local copy, and the upload comes later.
- To confirm that a change landed, view the memory in the Claude Console after the worker has synced.